"An edit that didn't bite" describes one kind of rejected candidate in an eval-driven cost-reduction search for a Claude-powered app. The mechanism predicted for the change does show in the measurements, but the cost only ties that of the incumbent, the configuration already in use. The candidate passes the mechanism gate and fails the cost-margin gate, which requires it to be strictly cheaper beyond a margin registered before round 1. Adoption needs all three gates, so the change is dropped.